**Why MCP servers can come and go without breaking the Claude Code cache**

In many Claude Code sessions, an MCP server can join late or disconnect partway through while the prompt cache remains usable. The cache breaks when the tool definitions in a request differ from the previous turn's, and here they don't: the list sent with the first request is reused throughout the conversation. Tools from a late-connecting server are offered as deferred definitions that Claude loads when needed. This behavior comes from tool search deferring MCP tools, the default on supported models.